**Q: What has to be recorded for every single adverse event in a protocol drafted with Anthropic's clinical trial protocol skill?**

The skill lists nine fields for each adverse event (AE):

- AE term, in the participant's words and then translated to medical terminology
- Start date
- Stop date
- Severity, as a CTCAE (Common Terminology Criteria for Adverse Events) Grade 1-5
- Seriousness, a yes or no on whether serious adverse event criteria are met
- Relationship: Not Related, Unlikely, Possible, Probable or Definite
- Action taken, such as intervention held, dose reduced, discontinued or none
- Outcome: resolved, resolved with sequelae, ongoing or fatal
- Treatment given for the AE

Severity and seriousness are separate entries, one a grade and the other a yes/no answer.